An intern at a brewery-inventory startup got into the Claude Console as an administrator, although her IAM policy was meant to allow only the lesser role. The team uses Claude Platform on AWS, where principals pick **Admin** or **Developer** when signing in from the AWS Console.

Her policy had one statement allowing `AssumeConsole` with a condition, and an older statement allowing `aws-external-anthropic:*`. The wildcard statement is the cause: any statement that allows `AssumeConsole` without a condition on `aws-external-anthropic:Capability` lets the principal select both roles.

The fix is to make the conditioned statement the only one that allows `aws-external-anthropic:AssumeConsole`. Its condition on `aws-external-anthropic:Capability` takes the value `developer` for the intern, or `admin` for someone who should select the Admin role. The wildcard statement has to be removed or narrowed so that it no longer covers `AssumeConsole`.